**Errors from workspace updates, cost reports and the Admin API**

A workspace update made through the Anthropic TypeScript SDK can come back with the code `user_profile_cleared`, and an Admin API call can come back with `api_key_requester_unconfirmed`. Size limits on cost reports have dedicated error codes as well. Support for all three groups reached the SDK on 2026-11-30, when version 1.15.0 was released.